**Troubleshooting: an MCP App view never shows the tool result**

*Applies to:* an MCP server written in JavaScript with the MCP Apps SDK (`@modelcontextprotocol/ext-apps`). An MCP App is interactive UI that the server renders in a Claude conversation.

A host that supports MCP Apps takes the URI in the called tool's `_meta.ui.resourceUri` field, fetches the resource at that URI, and renders its HTML in a sandboxed frame. Check each link of that chain in order.

**1. Does the tool point at the resource?** The value of `_meta.ui.resourceUri` should be the `ui://` URI under which the HTML is registered, such as `ui://quickstart/dice`.

**2. Is the MIME type right?** An MCP App resource must use `text/html;profile=mcp-app`. `registerAppResource` sets it, and the SDK exports the string as `RESOURCE_MIME_TYPE`.

**3. Is the client script allowed to load?** By default the frame accepts only scripts that are inline or from its own origin. If the HTML imports the browser client `App` from `unpkg.com`, the resource's `csp` setting must name that origin. This registration covers checks 2 and 3, where `DICE_UI` is the URI and `DICE_HTML` is the markup:

```js
registerAppResource(server, 'Dice view', DICE_UI, { description: 'Interactive view for roll_dice' }, async () => ({
  contents: [{
    uri: DICE_UI,
    mimeType: RESOURCE_MIME_TYPE,
    text: DICE_HTML,
    _meta: { ui: { csp: { resourceDomains: ['https://unpkg.com'] } } },
  }],
}));
```

A production server should bundle the client script into the HTML or serve it from its own origin, with only that origin in `resourceDomains`.

**4. Were the handlers set in time?** After `new App({ name: "Dice View", version: "1.0.0" })`, assign `app.ontoolinput` and `app.ontoolresult`, and only then run `await app.connect()`. In the reverse order, the first notifications for the tool's input and result can be missed.